**`.claude/hillclimb/<flow>/` as the report builder's target**

`.claude/hillclimb/<flow>/` is the flow directory of a `/claude-api hillclimb` run, the claude-api skill's loop for improving a Claude app against an eval. Every round, a report builder is run on this directory with `node` or `bun` to regenerate the HTML report, alongside the update to the status table. Timing matters: the builder is started only once the round's eval runner has exited. While the runner is still appending results, the build has to wait.